An escape-room venue gives players a hint assistant built on Claude Fable 5 through Claude in Amazon Bedrock. When ten minutes remain, hints should become more direct. The developer's workaround is a fake player message that begins with "STAFF NOTE:".

Mid-conversation system messages, which are system messages placed partway through a conversation, fit this case: the new instruction arrives as a system message instead of posing as a player. A July 15, 2026 release note, correcting earlier availability notes, listed where they worked:

- **Models:** Claude Fable 5, Claude Mythos 5 and Claude Opus 4.8
- **Platforms:** the Claude API, Claude in Amazon Bedrock, and Claude Models on Google Cloud (Google managed)
- **Beta header:** none required

The venue's pairing of Claude Fable 5 and Amazon Bedrock appears in both lists, so the developer can drop the fake message without adding a header.